2MB is the size above which the usage JSON for a Claude Code report gets cut down ahead of being placed in the HTML page. The cut applies to two sections, `top_prompts` and `cache_breaks`, each limited to 100 entries. Both are expected to be capped already when the analyzer outputs them. The instruction appears among the notes of Anthropic's session-report skill.